To make a Claude Code shortcut respond to Shift plus a letter, name the Shift modifier in the keystroke, as in `shift+k`. Capitalizing the letter does not achieve this. An entry written as `K` binds the same key as `k`, and an entry written as `ctrl+K` binds plain Ctrl+K, exactly like `ctrl+k`. The cause is that Claude Code reads key names in `~/.claude/keybindings.json` case-insensitively, which leaves the `shift` modifier as the way to ask for Shift.